The ai-governance-legal plugin, from Anthropic's claude-for-legal repository, puts a work-product header on every output, and the user's role decides which one. The role is collected in the cold-start interview, the plugin's setup conversation. A lawyer's outputs carry the header "PRIVILEGED & CONFIDENTIAL — ATTORNEY WORK PRODUCT". A non-lawyer's outputs carry "RESEARCH NOTES — NOT LEGAL ADVICE" and are also framed as research for an attorney to review.